**Q: A one-way NDA is an automatic RED in the commercial-legal plugin, isn't it?**

Not automatically. A one-way, or unilateral, NDA is one where one party discloses and the other only receives. The nda-review skill in Anthropic's commercial-legal plugin has Claude apply the team's playbook position on mutuality, and RED (stop, talk to legal first) can result where the playbook requires a mutual NDA. When the playbook doesn't address one-way NDAs for the context at hand, the skill tells Claude not to flag RED or exit immediately, because a one-way NDA is appropriate in some situations. Claude is instead to run a short one-way questionnaire with the user and surface the result for a human.